The procedure-coding skill from Anthropic's anthropics/healthcare repository gives Claude a two-tool route for CPT codes, both the five-digit codes and the Category II tracking codes written ####F. The route applies if a CPT lookup connector is available. In that case Claude queries `cpt_search_codes` with the service described in plain words taken from the note, and then confirms the result with `cpt_lookup_code`. The skill's README names this optional connector `cpt_codes`.